Annual depreciation and amortization in the Excel model that Claude builds for an equity research initiation is meant to come from two inputs: the capital expenditures (CapEx) schedule, to which it is linked, and the depreciation rates kept in the Assumptions. Claude applies those rates and calculates the yearly figure. These instructions form the Depreciation & Amortization item in Step 3 (Model Operating Expenses) of Task 2 in the initiating-coverage skill, in the equity-research plugin of Anthropic's financial-services repository.